A volunteer who runs broadcasts for a community orchestra wants a small control panel that shows how a Zoom rehearsal is set up for public viewing and lets him change it. The Live streaming tag of the Zoom Meetings API holds the relevant calls, as listed in the partner-built Zoom plugin for Claude, in the `meetings.md` reference within `anthropics/knowledge-work-plugins`:

```
GET   /meetings/{meetingId}/livestream         getMeetingLiveStreamDetails
PATCH /meetings/{meetingId}/livestream         meetingLiveStreamUpdate
PATCH /meetings/{meetingId}/livestream/status  meetingLiveStreamStatusUpdate
```

The panel reads livestream details with the `GET`. A `PATCH` on the same path updates the livestream itself. Its status has a separate operation, reached by adding `/status` and again using `PATCH`. In the paths, `livestream` is one word. Requests go to the base URL `https://api.zoom.us/v2`, with the rehearsal's ID substituted for `{meetingId}`.